Every month, an engineer at a travel-booking company pastes token counts from application logs into a spreadsheet so that finance can see what Claude costs. She would like an internal dashboard that pulls the numbers itself.

Claude Platform's Usage and Cost Analytics API is built for that kind of reporting. It provides usage endpoints and cost endpoints. Dimensions break the numbers down, and filters narrow them to the part that matters. The API uses a beta header, so her dashboard's requests need to account for it.

Two constraints shape the design: there are limits on date ranges and limits on time buckets, the intervals into which results are grouped. She should fit the dashboard's queries within both. The API's documentation on platform.claude.com gives the header, the available dimensions and filters, the exact limits, and the data freshness she can expect.